**`invalid_request_error` for async tools in the Messages API**

`invalid_request_error` with HTTP status 400 is the usual error for an invalid Claude Messages API request that uses async tools, meaning a request with the wait tool, a running result, or a late result. The API returns it before it calls Claude. Most of these messages begin with the path of the block or field at fault. A message that starts with `messages.2.content.0` points to the first block of the third message in `messages`.